**`installedUpdateEnforcementEnabled` on shared Windows computers**

`installedUpdateEnforcementEnabled` turns on Claude Desktop's automatic restart in third-party (3P) deployments that set `disableAutoUpdates`. On Windows, for installs from the `.msix` package, the restart closes the app and switches it to the newest version on the device. A computer that several people use carries two risks. The switch can end the tasks of anyone else signed in to it, and the newest version on the device can be one that was installed for someone else.